Zero data retention (ZDR) is an organization or workspace setting that blocks access to Fable 5/5.1/5.2 and Mythos 5/5.1/5.2 on Claude Platform. These models need 30 days of retention. With ZDR, or with any period shorter than 30 days, all requests to them fail with `400 invalid_request_error` and the message "In order to access this model, your organization or workspace must have data retention enabled." A perfectly valid payload fails the same way. ZDR is allowed with these models only if Anthropic has expressly authorized it, so look at the retention configuration before the request body.